Mei has just become an Owner on her game studio's Claude Enterprise account. The tools team has asked her for two Claude Code features, she has agreed, and now she cannot work out which screen holds the switches.

The place to look is the custom role itself. On Enterprise accounts, Claude Code cloud sessions and Remote Control are permissions that belong to custom roles, and Anthropic's claude.com changelog gives the instruction directly: "Edit a custom role in your admin settings to set them." Within a role, both appear on the Capabilities tab.

So Mei opens admin settings, edits the custom role that the tools team holds, goes to its Capabilities tab, and turns on Claude Code cloud sessions and Remote Control. Because the setting lives on the role, she can grant the features to this team without rolling them out to the whole studio at once.